Before approving a new tool for the finance team, Priya, an IT administrator, likes to know exactly what comes inside it. The team uses freee for bookkeeping and also for signing contracts electronically, so she wants to see whether the add-on they requested for Claude relates to both.

The listing for the freee plugin in the Claude plugin marketplace answers under "What's included". One item appears there: a skill named freee-api-skill. This skill works together with two components, freee-mcp and freee-sign-mcp.

The skill provides detailed API references and usage guides, and its coverage includes accounting as well as Sign, freee's electronic contract area. Priya can therefore record three exact names in her notes: freee-api-skill as the included skill, and freee-mcp and freee-sign-mcp as what it works with.